A sailing-charter itinerary tool is built on Claude Platform on AWS. When a broker complains that requests are being refused, the developer's triage script looks up the broker's record, finds no limit listed, and closes the case as "not an account issue."

That conclusion isn't safe. The script reads `enforcement_status` and `enforcement_actions` on the broker's user profile, the `uprof_` record for an end customer. On Claude Platform on AWS these fields don't always report enforcement actions, meaning Anthropic's restrictions and bans. A profile there can show an open action, or it can show `unrestricted` with an empty `enforcement_actions` list while one is open.

Don't let the script rule anything out from those fields on AWS. To ask Anthropic about a refused request, include its request ID and the user profile's ID.